Zendesk's custom agents, which are AI agents that Zendesk customers create for their own service work and which run on Claude, were credited with two results in Anthropic's Zendesk case study. Among customers running them, automated resolution rose by up to 10%, and human handle times fell by up to 80%. Both numbers are upper bounds, not averages.